**Joining stored activities to current Security posture results**

To find the organization for a stored Compliance API attestation activity, use its `organization_uuid`, which matches `organization_id` in the Security posture endpoint response. The activity field named `organization_id` carries an `org_` prefix. For the security control, pair the activity's `control` with `controls[].id`, reading `mdm_cowork_required_organization` as `mdm_chat_required_organization`. To confirm the same attestation, parse the `created_at` of the newest `attested`, `changed`, or `renewed` activity as a time and compare it with the parsed `attestation.attested_at` when the response includes the attestation.